Kwame is finishing a video-call page for a remote chess club. Members keep asking whether their own camera is live, so he wants a small line at the top showing the current person's name and camera status, without searching the full participant list for them.

The page uses `@zoom/videosdk-react`, which has a hook for exactly the local user: `useMyself()` returns that user in the current session. The example in the Zoom plugin's React Hooks reference reads two of its fields, `userName` and `bVideoOn`:

```tsx
const myself = useMyself();

return (
  <div>
    {myself.userName} - {myself.bVideoOn ? 'Video On' : 'Video Off'}
  </div>
);
```

Kwame notes that this example takes the name from `userName`, whereas the example for the all-participants hook `useSessionUsers()` reads `displayName` from each participant.